**`allowManaged*Only` keys in Claude Code**

The `allowManaged*Only` keys are locks that administrators deploy in Claude Code managed settings for allow rules and allowlists. Without them, a developer can add entries to lists such as `permissions.allow` and `allowedMcpServers`. Deploy the matching key for each list that has one, such as `allowManagedPermissionRulesOnly` for permission rules and `allowManagedMcpServersOnly` for the MCP server allowlist. When you set `allowManagedPermissionRulesOnly`, also move the deny and ask rules you rely on into managed settings.

```json
{
  "permissions": {
    "deny": ["Read(./.env)"]
  },
  "allowManagedPermissionRulesOnly": true
}
```